# How to set a Claude Code plugin's `userConfig` values

A Claude Code plugin can declare `userConfig` options in its manifest: settings, such as an API address, that the person installing the plugin fills in. `claude plugin install` in the shell doesn't prompt for them, so you supply them yourself, either during the install or after it.

## During the install

Add one `--config KEY=VALUE` flag for each option you want to set:

```shell
claude plugin install my-plugin@my-marketplace --config api_url=https://example.com
```

A plugin with two options to fill takes two `--config` flags. Then read the output. Once all options have values, it contains no `not yet set` line.

## Check for a mistyped key

The key must be one that the manifest declares. An undeclared key doesn't stop the install. The plugin is installed without that value, and the command reports:

```text
⚠ Installed, but --config not applied: --config key "<key>" isn't declared in this plugin's userConfig.
```

The keys that the plugin does declare follow the message, so you can compare your spelling against them.

## After the install

To fill in values later, start a Claude Code session and open the configuration dialog by typing this at the Claude Code prompt:

```text
/plugin configure my-plugin@my-marketplace
```

If you would rather stay in the shell, use `claude plugin configure`. It reports which options still have no value, and it saves values that you pipe in on stdin. That shell command needs Claude Code v2.1.285 or later.